Some teams prefer working in the Claude Platform Console, while others would rather script changes against the Admin API. Either path lets them add a telemetry destination and select the workspaces that go with it. Doing so sets up the OpenTelemetry tracing form that Claude Platform calls API tracing, which is distinct from SDK tracing and its per-language install. Instructions live at `https://platform.claude.com/docs/en/manage-claude/opentelemetry/api.md`.